# A pairing session on rebuilding history after a summary

Two engineers were wiring on-demand compaction into a chat service on the Claude API. In this beta, a request with `"compaction": {"type": "summarize"}` returns one `compaction` block that contains a readable summary and a `signature`.

**Ines:** We sent messages one to ten for summarization. What does the next request look like?

**Tomas:** The returned assistant message replaces those ten. We copy the block untouched, signature and all, and send the `compact-2026-09-04` header on every request that carries it.

**Ines:** Must it be a separate message?

**Tomas:** It can be its own `assistant` message, or it can be the first content block of the first message, `user` or `assistant`. What matters is that it leads `messages`. If message ten is still sitting ahead of it, we get a 400 with `compaction_block_misplaced`.

**Ines:** Message eleven is Claude's reply to ten. It landed while the summary was being generated.

**Tomas:** Then the summary doesn't cover it, so it goes right after the block as it is. The API hands everything after the block to Claude unchanged. Compaction in the background builds on that.

**Ines:** That gives us two `assistant` messages back to back.

**Tomas:** Which is allowed here, since the block is still first.

**Ines:** And when the conversation grows long again, do we stack a second block behind the first?

**Tomas:** No. A request carries exactly one. We send the `compaction` parameter again with the history as it stands, old block included. The block that comes back summarizes the previous summary together with everything that followed it, and after that we send only the new one.